Version 2.1 of the Contributor Covenant is the text from which Anthropic's Claude for Legal project adapted its rules for participants, which cover expected behavior, unacceptable behavior, scope, reporting and enforcement. The credit is given at the end of the adapted document, which is the Code of Conduct stored as `CODE_OF_CONDUCT.md` in the GitHub repository anthropics/claude-for-legal.